**Message to a new teammate: our C# setup for Claude on Google Cloud**

Welcome aboard. Before you add a package reference, check which Google Cloud offering your project uses, because the official Anthropic C# SDK has two packages for that cloud and the dividing line is who manages the offering.

Claude Models on Google Cloud (Google managed) is served by `Anthropic.Vertex`. Claude Models on Google Cloud (Anthropic managed) is served by `Anthropic.GoogleCloud`, whose client is `AnthropicGoogleCloudClient`. That client is in beta. Our service uses the Anthropic-managed offering, so it references `Anthropic.GoogleCloud`.

The client takes a workspace ID in one of two ways. You can set `WorkspaceId` on an optional `GoogleCloudClientOptions` value, or you can set the `ANTHROPIC_GOOGLE_CLOUD_WORKSPACE_ID` environment variable. We use the variable. If you worked with Claude Platform on AWS before, note the difference: its beta `AnthropicAwsClient` has `WorkspaceId` on the client itself, and its variable is `ANTHROPIC_AWS_WORKSPACE_ID`.

You will see sibling NuGet packages when you search. Each platform has its own: `Anthropic.Bedrock` is for Amazon Bedrock, `Anthropic.Foundry` is for Microsoft Foundry, and `Anthropic.Aws` is for Claude Platform on AWS, which is available in beta. Our project needs none of those three.

Leave one line in our startup code as it is. The call `AddSource("com.anthropic.sdk.csharp*")` on the OpenTelemetry tracer provider registers the SDK's sources, and the trailing `*` belongs in the string. With those sources registered, every request that the SDK sends yields one span.